A legal operations analyst has been asked to suggest which tasks his department should try first with AI. Rather than guess, he wants to know what other in-house teams already hand to it most often.

The 2026 FTI Consulting / Relativity General Counsel Report ranks the top generative AI use cases inside legal departments. Summarization came first at 83%. Contract clause identification followed at 63%, and transcription was third at 53%. Anthropic repeats these three figures in the foreword of its guide "Claude for the legal industry". The numbers describe legal departments, which matches the analyst's setting, and they show where use was concentrated at the time of the 2026 report. He can list the three tasks in that order, each with its percentage.